**Why an artifact app or its program may still be running**

An admin who has switched off a Claude artifact app setting (beta) would normally see open apps close and their programs stop, yet some activity can persist. The computer may be offline and holding the organization setting it last received. The program may have separated itself from its app, or the user may have selected a different organization. Previously installed apps also continue to open where sign-in is restricted to listed organizations through `forceLoginOrgUUID`.